# Near-miss review: a failed save during an EFS rollout

**Context.** A platform team was enabling Enterprise Frontier Safeguards (EFS, in beta) on Claude Models on Google Cloud (Anthropic managed). No requests had been sent when the issues below were caught.

**Finding 1: the plan targeted the Default Workspace.** That workspace can't use EFS. The team created a new workspace at platform.claude.com/settings/workspaces, which is the right move even when other workspaces exist. The creation flow offered no selectable **Enterprise Frontier Safeguards** card, and the organization had no Legacy Zero Data Retention arrangement, so the admin continued on the Data retention page. Had the card been selectable, the admin could have picked it, the bucket under both storage settings, and any key during creation.

**Finding 2: the save failed.** The admin filled **Sealed Safety Data storage** and skipped **Safety Case and Transcript storage**. A save with the second setting empty fails. Both settings take the same bucket.

**Finding 3: the selected bucket wasn't the intended one.** A colleague noticed before the retry. Once a workspace uses a Cloud Storage bucket, the bucket is tied to the organization, the tie should be treated as permanent, and the storage destination can't be deleted. The **Safety Case and Transcript storage** value also can't be cleared while the workspace is on EFS. A later move to another bucket would have started with the Anthropic account team.

**Finding 4: nobody had checked the Compliance API.** Requests made while it's off might lack a Transcript even after it's turned on. The admin verified the **Compliance API** toggle at platform.claude.com/data-controls/compliance.

**Action.** The workspace receives no requests until the setup check begins, and the Compliance API stays on.